**Role-restricted members in Claude Tag channels and threads**

A role-restricted member, in Claude Tag on the Enterprise plan, is someone whose roles don't grant **Claude Tag in Slack** while **Restrict to roles with Claude Tag access** is on. In Slack channels where Claude responds without being tagged, this member's messages never trigger a response. In a thread that an allowed member started, the restricted member's replies reach Claude marked as coming from someone who can't use it. Claude can read those replies as context and doesn't act on them.